**`OBJECT_FINALIZE` notifications for EFS**

`OBJECT_FINALIZE` is the event type used for the Pub/Sub notifications on a platform's Enterprise Frontier Safeguards (EFS, beta) buckets on Google Cloud. They exist so that no Safety Case or Safety Notice goes unnoticed. Enable Pub/Sub in the bucket's project, then create two notifications on every bucket, one per object prefix, both publishing to `efs-cases`:

```bash
gcloud services enable pubsub.googleapis.com --project=BUCKET_PROJECT_ID

gcloud storage buckets notifications create gs://YOUR_BUCKET \
  --topic=efs-cases --event-types=OBJECT_FINALIZE \
  --object-prefix=review-cases/ --project=BUCKET_PROJECT_ID

gcloud storage buckets notifications create gs://YOUR_BUCKET \
  --topic=efs-cases --event-types=OBJECT_FINALIZE \
  --object-prefix=review-notices/ --project=BUCKET_PROJECT_ID
```